On Friday afternoon, the admin of a pottery studio's kiln-booking service is about to go on leave. She is the one who clicked through the Claude Console, so her colleague asks which values he needs from her before he can provision the server on Monday.

He is deploying MCP tunnels on Claude Platform (research preview) with Docker Compose and programmatic access, where the setup component authenticates through Workload Identity Federation. She should hand over two identifiers: the federation rule ID, which begins with `fdrl_`, and the organization ID. He exports both in his shell first and then runs the `setup` service, which reads them from the environment:

```bash
export ANTHROPIC_FEDERATION_RULE_ID=fdrl_...
export ANTHROPIC_ORGANIZATION_ID=00000000-0000-0000-0000-000000000000
docker compose run --rm setup
```

The run also needs `ANTHROPIC_IDENTITY_TOKEN`, an OIDC JWT that he mints from the host's own identity provider.